A QA lead has a dashboard with a panel meant to show Claude's reasoning beside each test fix. His Python Agent SDK app runs on `claude-opus-5-5` with thinking turned on, yet the panel stays empty.

The cause is a default. On Claude Opus 4.7 and later, the API default for the thinking `display` field is `"omitted"`, so thinking text is not returned. To receive thinking content in `ThinkingBlock` outputs, the app has to set `display` to `"summarized"` in its `ThinkingConfig`, the value passed to the `thinking` option:

```python
from claude_agent_sdk import ClaudeAgentOptions

options = ClaudeAgentOptions(
    model="claude-opus-5-5",
    thinking={"type": "adaptive", "display": "summarized"},
)
```

The `display` key is accepted by the `adaptive` and `enabled` variants of `ThinkingConfig`; the `disabled` variant has only `type`.